**I'm migrating an agent from a stored token to a workload authorization grant. While both credentials exist for the same server, does WAG change how the overlap is resolved?**

No, WAG adds no logic of its own. In Claude Managed Agents, a `wag` credential (workload authorization grants are in beta and available by request) is treated like any other MCP credential when something else matches the same server.

An overlap can take two forms during your migration. If both credentials would sit in one vault, the ordinary rules for adding a credential to a vault cover the duplicate. If they sit in different vaults, the ordinary rules for referencing vaults at session creation cover the match. Whatever you already know about those two cases for other MCP credentials carries over to `wag` unchanged.